When an avatar comes back recognisable as the same person yet looking polished and synthetic, with the uploaded selfie's lighting, grain and lo-fi character missing, the QuickDesign skill points to the prompt's wording. Its avatar reference says `nano-banana-2` / Gemini Flash Image renders a new picture merely inspired by the references when given a request like "Compose a vertical 9:16 UGC selfie frame using two references...". QuickDesign, a plugin in anthropics/claude-plugins-community, calls this kind of wording compose-style.